**Need a fixture for unit tests: what does a cited two-field extraction return?**

*I want to mock the Claude Messages API response before calling it.*

Take a plain text document titled "My Document" containing "The grass is green. The sky is blue.", with citations enabled. Ask `claude-opus-5-6` for `grass_color` and `sky_color`, one cited "field: value" line each. An example response has four text blocks:

```json
{
  "content": [
    { "type": "text", "text": "grass_color: " },
    { "type": "text", "text": "green", "citations": [
      { "type": "char_location", "cited_text": "The grass is green. ",
        "document_index": 0, "document_title": "My Document",
        "start_char_index": 0, "end_char_index": 20 } ] },
    { "type": "text", "text": "\nsky_color: " },
    { "type": "text", "text": "blue", "citations": [
      { "type": "char_location", "cited_text": "The sky is blue.",
        "document_index": 0, "document_title": "My Document",
        "start_char_index": 20, "end_char_index": 36 } ] }
  ]
}
```

The two label blocks are uncited, and the line break begins the third block. Add a fixture where a cited block holds a whole line, because that shape also occurs.